**Q: I maintain a few Claude Code plugins side by side. Can the `skills` path in one `plugin.json` climb up a level to a shared sibling folder?**

No. Paths in a Claude Code plugin manifest are relative to the plugin root and start with `./`. If a path resolves to somewhere outside the plugin root, Claude Code drops it and reports:

```text
<component> path escapes plugin directory
```

That message differs from `commands path not found: <path>` and its `skills`, `agents`, and `hooks` forms, which mean nothing exists at the resolved location. For shared files, move them inside the plugin directory or reference them through a symlink inside it, since an installed plugin loads from a copy in Claude Code's cache.